429 Too Many Requests is the Admin API's answer to a request that goes over a rate limit. Which limit depends on the call. Invite creation is held to 1,200 requests per hour, a limit of its own. The other Admin API endpoints, such as those that list Claude Enterprise members or groups, draw on one shared limit of 100 requests per minute for each organization.